Message threads on the Claude Messages API (beta, header `message-threads-2026-08-12` on every request) keep a conversation on the server and only ever add to it. Because they are append-only, stored turns cannot be exchanged for a summary. Compaction therefore happens across two threads. Your application writes the summary in its own code, then sends it as an ordinary message in a fresh create request. That request repeats `system` and `tools`, just as the first create request did, and carries this field:

```json
"thread": {"type": "create"}
```

Later continue requests use the latest response `id` of the new thread.